**My paragraph won't fit its box. Under Anthropic's pptx skill, can Claude just keep making the font smaller until it does?**

Only down to a floor. The pptx skill in the anthropics/skills repository says text must never overflow its shape, and reducing the font size is one permitted fix, alongside splitting across slides and enlarging the container. In a deck that Claude creates, though, body text should not go below 14pt and captions should not go below 10pt. Once that floor is reached, Claude is told to cut words, enlarge the container or split the slide.

The rule differs for an existing deck or a template. When editing one of those, Claude matches the sizes that the deck already uses.